**`grade_completion(output, golden_answer)` for model-based grading**

`grade_completion` is the Python function that has Claude grade one eval output in the Claude Cookbook recipe "Building evals" (March 3, 2024). It builds the grader prompt with the golden answer (the reference criteria) as rubric, gets Claude's completion, and keeps only the label, ignoring the thinking. Missing tags raise a `ValueError`. Here `client` is the API client and `MODEL_NAME` names the model.

```python
import re

def build_grader_prompt(answer, rubric):
    user_content = f"""You will be provided an answer that an assistant gave to a question, and a rubric that instructs you on what makes the answer correct or incorrect.
Here is the answer that the assistant gave to the question.
<answer>{answer}</answer>
Here is the rubric on what makes the answer correct or incorrect.
<rubric>{rubric}</rubric>
An answer is correct if it entirely meets the rubric criteria, and is otherwise incorrect.
First, think through whether the answer is correct or incorrect based on the rubric inside <thinking></thinking> tags. Then, output either 'correct' if the answer is correct or 'incorrect' if the answer is incorrect inside <correctness></correctness> tags."""
    messages = [{"role": "user", "content": user_content}]
    return messages

def get_completion(messages):
    response = client.messages.create(model=MODEL_NAME, max_tokens=2048, messages=messages)
    return response.content[0].text

def grade_completion(output, golden_answer):
    messages = build_grader_prompt(output, golden_answer)
    completion = get_completion(messages)
    pattern = r"<correctness>(.*?)</correctness>"
    match = re.search(pattern, completion, re.DOTALL)
    if match:
        return match.group(1).strip()
    else:
        raise ValueError("Did not find <correctness></correctness> tags.")
```